To show a group to a person in readable form rather than as an ID like `rbac_group_abc123`, use the two text values that the Claude API returns with it. A label such as "Engineering Team" comes from the `name` field, and explanatory text such as "All members of the engineering organization" comes from `description`. Both are strings in the response of Get Compliance Group (`GET /v1/compliance/groups/{group_id}`).